**Tracing a fully silent run**

An agent that never shows the user anything receives reminders after its 5th, 10th and 15th silent steps in Anthropic's Python example for the Claude API (beta), and none after that. The spacing comes from resetting the silent-step counter to 0 with each reminder, while a second counter of reminders climbs by one. Should Claude speak at any step, `quiet_steps = reminders = 0` clears both counters and the full allowance returns. The interval and the ceiling are two constants:

```python
QUIET_LIMIT = 5    # silent steps before a reminder
MAX_REMINDERS = 3  # reminders allowed while the agent stays quiet
```